A monthly Claude API credit of $200 USD is the amount that comes with the Claude Ultra plan, while a credit of $100 USD is the amount for the Claude Max plan. An Ultra subscriber therefore receives twice what a Max subscriber does. On either plan, receiving the money depends on first linking a Claude Console organization to the subscription.